The `org:admin` scope gives a Workload Identity Federation access token the Claude Platform Admin API, such as organization members, invites, workspaces, and API keys, but it has limited power over federation itself. The token can create or modify a federation rule only when that rule is scoped to `workspace:developer` or `workspace:inference`. It also cannot update an issuer that backs a rule with any other scope.